**What URL do I POST to for a new Managed Agents session on Claude Platform on AWS?**

Send the POST request to this address:

```
https://aws-external-anthropic.$AWS_REGION.api.aws/v1/sessions
```

The AWS region sits inside the hostname, between `aws-external-anthropic` and `api.aws`, so set `$AWS_REGION` before you build the URL. The path, `/v1/sessions`, is the same Create Session path that the beta Claude Managed Agents API uses on `https://api.anthropic.com`. Changing the host alone is not the whole switch: requests to the AWS hostname are signed with AWS SigV4 rather than authenticated with an Anthropic API key, and the region also appears in curl's signing string, `aws:amz:$AWS_REGION:aws-external-anthropic`.